Platform availability for citations, the Claude feature that returns the document passages supporting each claim, is marked stable on seven platforms: the Claude API, Amazon Bedrock, Amazon Bedrock (bedrock-runtime), Claude Platform on AWS, Claude Models on Google Cloud (Anthropic managed), Claude Models on Google Cloud (Google managed) and Microsoft Foundry. The feature is also eligible for ZDR (zero data retention), although restrictions apply to Covered Models.